How high can a day of session reviews climb before self-hosted Claude Managed Agents halts them? The ceiling is $2,000 USD, and list prices are the yardstick for that figure. It applies to risk detection, whose checks review agent sessions by calling Claude Haiku 5.5 through the server's inference provider. Checks stop at that amount, which is the feature's daily spend limit.